Henrik owns a two-person studio and does the administration himself. A law office he built a site for now needs its own account, ownership of that site, an easy sign-in link and an allowance to spend. He wants to know exactly which actions handle this customer side of the work from a Claude chat.

In the extension for Lindo AI, a website builder platform for agencies, five tools cover it: `create_client`, `list_clients`, `assign_website`, `generate_magic_link` and `allocate_credits`. The first two, `create_client` and `list_clients`, are for managing clients. Henrik would turn to `assign_website` for assigning a website, `generate_magic_link` for generating a magic login link, and `allocate_credits` for allocating credits. According to the Lindo AI listing in the Claude marketplace, these tasks can all be done without leaving the conversation.